**How to assemble and run a Claude XML agent in LangChain (Python)**

These steps follow the Claude Cookbook tutorial "Claude RAG agents with LangChain v1" of March 14, 2024, which pins langchain 0.1.11 and langchain-anthropic 0.1.4. They assume a Claude API key and a list of LangChain tools named `tools`. In the tutorial, that list holds one search tool for arXiv papers.

1. Connect to Claude through `ChatAnthropic`. The tutorial's comment recommends replacing "opus" with "sonnet" in the model name when speed matters.

```python
from langchain_anthropic import ChatAnthropic

llm = ChatAnthropic(
    ANTHROPIC_API_KEY=ANTHROPIC_API_KEY,
    model_name="claude-opus-5-5",  # change "opus" -> "sonnet" for speed
)
```

2. Compose the agent with LangChain Expression Language (LCEL), where `|` chains the input mapping, the prompt, the LLM and the output parser.

```python
from langchain import hub
from langchain.agents.output_parsers import XMLAgentOutputParser

prompt = hub.pull("hwchase17/xml-agent-convo")

def convert_intermediate_steps(intermediate_steps):
    log = ""
    for action, observation in intermediate_steps:
        log += (
            f"<tool>{action.tool}</tool><tool_input>{action.tool_input}"
            f"</tool_input><observation>{observation}</observation>"
        )
    return log

def convert_tools(tools):
    return "\n".join([f"{tool.name}: {tool.description}" for tool in tools])

agent = (
    {
        "input": lambda x: x["input"],
        "chat_history": lambda x: x["chat_history"],
        "agent_scratchpad": lambda x: convert_intermediate_steps(x["intermediate_steps"]),
    }
    | prompt.partial(tools=convert_tools(tools))
    | llm.bind(stop=["</tool_input>", "</final_answer>"])
    | XMLAgentOutputParser()
)
```

3. Hand the agent to an `AgentExecutor`. The executor takes the original list of tool objects, and not the string that was written into the prompt.

```python
from langchain.agents import AgentExecutor

agent_executor = AgentExecutor(agent=agent, tools=tools, verbose=True)
```

4. Call `invoke` on the executor with a dictionary that holds the user's message under `input` and an empty `chat_history`. The answer sits under the `output` key of the result.

```python
user_msg = "can you tell me about llama 2?"
out = agent_executor.invoke({"input": user_msg, "chat_history": ""})
print(out["output"])
```